A mortgage brokerage runs online appointments in which a client waits in a lobby until the advisor lets them in. Testers report that the client does arrive in the main call but looks at an empty space where the advisor should be.

The Zoom plugin's troubleshooting guide describes this failure in custom waiting-room to main-session transfers built on the Zoom Video SDK for web, and it gives three likely causes. The advisor may not be publishing video at all, in which case `bVideoOn` is false for that user. An event listener race may occur during the rejoin from the waiting session to the main session. Or the app may have attempted to attach video too early, while the stream was still becoming ready. The advisor's `bVideoOn` value is visible through `client.getAllUser()`.